Two colleagues at a record label disagree about a number. The administrator's browser shows fewer failing Claude Enterprise security controls than the morning email that the developer generates, and one item carries a different label in each place.

Neither view is broken. The Security posture page and the Compliance API response from `GET /v1/compliance/organizations/{organization_id}/security_posture` label two kinds of control differently:

| Control | Page | `rating` in the response |
| --- | --- | --- |
| Automatic check fails, Completed attestation in effect | Passed | `failed` |
| `status` is `attestation_not_enabled` (nobody can attest) | Descriptive | `not_attested` |

The first row can push the email's `failed` count above the page's and its `passed` count below. The `failed` rating also covers controls attested as Failed (`control_failed`). The email should state that its figures come from the API, and it should leave `attestation_not_enabled` entries out of its not-attested count to match the page's label.